The portfolio prompt for Anthropic's `xlsx` Excel skill in the Claude Cookbook notebook "Claude Skills for financial applications" follows a sheet-and-section outline. It names each sheet, splits the sheet into labeled sections that carry their own data, and finishes with a formatting request. The outline below omits the data.

```text
Sheet 1 - "Portfolio Overview":
Section 1 - Holdings (top of sheet):
Section 2 - Portfolio Summary:
Sheet 2 - "Sector Analysis & Risk":
Section 1 - Sector Allocation:
Section 2 - Key Risk Metrics:
Section 3 - Rebalancing Recommendations:
Apply professional formatting with clear sections and headers.
```